**Ending a Claude plan through Google Play**

Prompts in Google Play finish the cancellation of a Pro, Max, or Ultra plan that was purchased via Claude for Android. To reach them, use the app's side menu, tap the gear, initials, or photo shown at the bottom, choose "Billing," and then choose "Manage subscriptions." Subscribers who have uninstalled the app can instead follow Google's Play Store resource named "Cancel, pause, or change a subscription on Google Play."